**I've been asked to get our company verified on Claude. Is it enough to bring the company paperwork, or do they need something from me personally too?**

You need both. For business verification on Claude, where you verify on behalf of an organization, gather this identifying information about the organization:

- its legal name
- its address
- its business registration number

On top of that, bring what an individual would need: a valid government-issued photo ID, as a physical document in hand, and a phone with a camera, because you may be asked for a live selfie. Double-check the registration number before submitting, since an incorrect one is among the reasons verification can fail.